# Release checklist: retiring the development key

A Swift app built on Claude for Foundation Models usually starts life with a Developer API key. The package, in beta for iOS 27, macOS 27, visionOS 27 and watchOS 27 (all beta releases), makes Claude a server-side model in Apple's Foundation Models framework. Work through these items before shipping.

**1. Find every `.apiKey`.** During development the credential is a Developer API key scoped to one workspace:

```swift
ClaudeLanguageModel(name: .sonnet5, auth: .apiKey("YOUR_API_KEY"))
```

A key inside a shipped app can be extracted by anyone, and their requests are billed to your account. The release build needs App Attest or a proxy instead.

**2. If you chose a proxy, point the app at it.** The `.proxied` mode sends traffic to the back end named in `baseURL`:

```swift
ClaudeLanguageModel(
  name: .sonnet5,
  auth: .proxied(headers: ["X-App-Token": "..."]),
  baseURL: URL(string: "https://api.example.com/claude")!
)
```

Those headers accompany every request, which lets the proxy decide whether the caller is allowed. A proxy that needs none takes `[:]`.

**3. Confirm the server adds the credential.** What arrives at the proxy is an ordinary Messages API request. The proxy sets `Authorization: Bearer <credential>`, using either a Workload Identity Federation access token or a Developer API key, and passes the request on to `https://api.anthropic.com`.

**4. Handle failed authentication.** The package reports it as `ClaudeError.missingCredential`. Apps that use App Attest see `ClaudeError.attestationFailed` instead.

**5. Keep a general `catch`.** Other API errors, such as a permission error or an invalid request, have a type that the package doesn't make public. Their `localizedDescription` holds the API's message.